The `id-token: write` permission lets a GitHub Actions job request an identity token. GitHub issues such a token only to jobs that explicitly request it, so a workflow that uses Workload Identity Federation to exchange the token for Claude API access has to declare this permission. It can be added at the workflow level or at the job level:

```yaml
permissions:
  id-token: write
  contents: read
```